**I've spent months tuning very detailed, step-by-step skills for older Claude models. More instruction is always safer, so I can carry them over to Claude Fable 5 unchanged, right?**

Not necessarily, and they might make results worse. Skills written for prior models are often too prescriptive for Claude Fable 5, and that excess prescription can degrade output quality.

Treat the move to Claude Fable 5 as a refactor of your existing prompts and skills. Review each older instruction and compare results with and without it. Where the default performance of Claude Fable 5 is better, consider removing the instruction. The jump in capability is also a good occasion to re-evaluate which tools and guardrails you still need.